A live sports site has Claude draft match recaps at the final whistle, and editors complain about waiting for the text. The developer wants more speed from the Claude API.

Fast mode on Claude Platform is the feature to evaluate, and it has conditions. Only specific models support it, and some of those need a beta header. Platform availability, access and pricing are particular to the feature, including which tokens the pricing applies to. It has rate limits, interacts with caching, and cannot be combined with certain things. A fallback pattern is documented as well.

The developer should also check what fast mode speeds up, since output tokens per second and time to first token are different measures. Each point is covered at:

```
https://platform.claude.com/docs/en/build-with-claude/fast-mode.md
```